**YMCA South Australia: A Large Network and a Small Central Team**

YMCA South Australia is a nonprofit social enterprise. It delivers recreation, aquatics, gymnastics, children's services and allied health programs at more than 65 locations in South Australia, employs around 1,250 staff, and earns over $50 million in annual revenue, predominantly through government contracts.

The network includes 16 recreation contracts covering aquatic centers, fitness facilities and gymnastics centers, around 50 after-school care and early learning sites, and specialist programs. These reach from metro Adelaide to regional centers like Port Lincoln and Whyalla. One corporate services team, small relative to the network it supports, handles marketing, technology, finance, risk, and people and culture for all of it.

The Claude customer case study on the organization describes its challenge before adopting Claude as one of scale. Every site generates its own membership, attendance, financial and program data. With multiple databases and thousands of records, comparing performance across sites took enough manual effort that it wasn't happening as often or as deeply as the organization needed. The same limited capacity had to produce a high volume of communications, operational documentation, tender submissions and stakeholder reports.

Devan Seamans, Head of Marketing and Technology, stated the aim directly: "We needed a way to multiply output." The goal, in Seamans's words, "was to reduce time on repeatable, structured work so the team could focus on strategy and relationships."